**We've got a rewrite that will take a couple of weeks and dozens of tasks. I shut my laptop every night, and I really don't want to babysit each session. Which Claude Code option matches that?**

Use a project. In Claude Code, a project is one ongoing conversation at claude.ai/code or in the desktop app, where Claude starts parallel sessions called threads. It's the fit when three things are true, and you've named all of them: the work covers many tasks across days or weeks, it should carry on while your machine is off, and you would sooner describe it once than dispatch and track every session by hand. Leave the threads in the cloud so they don't depend on your laptop. Projects are in public beta on Pro, Max, Ultra, Team, and Enterprise.